**Eligibility note: which Enterprise organizations can use Chat and Cowork unified**

The new unified Claude experience brings chat and Cowork together on web, desktop, and mobile for Enterprise plans, where admin settings call it Chat and Cowork unified. It is off by default in existing organizations and turns on by default on November 16, 2026. Three organization configurations currently rule it out.

| Configuration | Available now? | Stated outlook |
|---|---|---|
| Zero data retention (ZDR) | No | None given |
| HIPAA-ready configuration | No | Support expected after general availability |
| Customer-managed encryption keys (CMEK) | No | Support planned for a later release |

In an organization with any of these, admins cannot turn on Chat and Cowork unified. Members are not left without tools, since chat and Cowork go on working as they do today.

**Order of changes does not get around CMEK.** An organization that enables the unified experience first and turns on CMEK afterward loses the unified experience: it becomes unavailable. An admin planning both changes should account for that before moving members over.

**What an eligible organization sees in analytics.** Every organization that can turn on the unified experience gets a Chat and Cowork unified page under Apps in the analytics dashboard, visible to admins who can view analytics. The page reports daily active users and is present even before the experience has been switched on. After a rollout starts, fresh activity may need as long as two days to reach the dashboard.